**What can and can't I do to a scheduled deployment's spending cap after launch? Short version, please.**

For a scheduled deployment in Claude Managed Agents (beta), the `budget` update rules differ from a session's:

- You can supply `budget` when creating the deployment or in a later update.
- Sending `budget: null` on update clears it.
- A cleared budget can be added back later.

What a deployment update can't do is reach sessions already in progress. The cap is copied onto each session when the schedule fires, so a change applies from the next fired session. Running sessions keep the cap they were created with, and you change those through their own session update.